A student writing her first integration for a campus events club keeps looking for a task's title at the top level of the reply and finding nothing. She also isn't sure how to wrap what she sends back.

The Asana REST API uses envelopes, as described in the asana-api skill's endpoint reference in anthropics/claude-tag-plugins. A read returns `{"data": ...}`, so the task's fields sit inside `data`. A failed call returns `{"errors": [...]}` instead, so checking which key is present tells her whether the call worked. Writes send `{"data": {...}}` and may add an `{"options": {...}}` sibling next to `data`, which holds `opt_fields` or `opt_pretty`.

A write body that renames a task looks like this:

```json
{"data": {"name": "Book the auditorium"}}
```